**Q: I assume the Anthropic and Lovable webinar is all slides and talk, with no actual coding shown?**

That assumption is mistaken. The on-demand webinar "Building for production ready use-cases: How Lovable scales with Claude" includes live coding demonstrations. According to Anthropic's listing, it pairs those demos with detailed insights on customer usage and adoption. Anthropic says this material lets viewers see concrete performance benchmarks and pick up actionable strategies for implementing Claude in their own development workflows. Practical strategies for bringing Claude into a development workflow also appear among the session's stated learning points.